An internal IT helpdesk agent on Claude kept searching the knowledge base twice for the same article, so its developer added a prompt line meant to stop the repeats. The bill for the next eval run was lower, and he is ready to merge.

One check remains. The mechanism gate, the third adoption gate in an eval-driven cost-reduction search after quality band and cost margin, asks whether the predicted cause of the saving shows up in the measurements. An edit that claims to remove duplicate lookups has to produce fewer tool calls, and a smaller bill alone doesn't count.

He counts tool calls per task in the transcripts from before and after the edit. A drop confirms the mechanism. An unchanged count means the saving is an unexplained confound, and the edit is rejected.